**How to map a point from Claude back onto a 1920×1080 screenshot (Python)**

Suppose a test tool asks a standard-resolution-tier Claude model where a button is and receives the pixel point `(728, 410)`. That point belongs to the screenshot as Claude resized it to suit the model's native resolution, so it needs converting before the tool clicks.

**1. Know the two limits.** Claude picks the biggest size that keeps the aspect ratio while respecting both a maximum side length and a budget of visual tokens (one token per 28×28 patch). The standard tier allows 1,568 px and 1,568 tokens. The high-resolution tier allows 2,576 px and 4,784 tokens.

**2. Use the size that really results.** With nearly all screenshots and photos the token budget decides, and side length matters only for elongated shapes such as panoramas or tall phone captures. On the standard tier this screenshot becomes 1456×819. Scaling by hand to 1568×882 would move every coordinate visibly off target, so for other sizes run the reference resize implementation in Anthropic's vision coordinates guide.

**3. Rescale.**

```python
original = (1920, 1080)
resized = (1456, 819)
x, y = 728, 410

click_x = x * original[0] / resized[0]  # 960.0
click_y = y * original[1] / resized[1]  # about 540.7
```

**4. Leave padding out of the division.** Claude extends each image with empty space on the right and bottom to a multiple of 28 pixels, so the height of 819 is padded to 840. Dividing by 840 would give about 527.1 for y, which is wrong.

To skip step 3 altogether, shrink the screenshot to 1456×819 before uploading it. The returned coordinates then match that file one-to-one.